**I want my own code to decide when each tool actually runs. What does the Java SDK offer for that?**

*We'd like to show a confirmation prompt before some of the tools Claude asks for.*

That is custom control over execution, so write the loop yourself. In the Anthropic Java SDK, you register tool classes with `addTool()` on the beta `MessageCreateParams` builder and send the request with `client.beta().messages().create(...)`. Your code then looks at each `BetaToolUseBlock` in the response, calls the tool, and sends the result back. Since you make the call, you can put a prompt in front of it.

The SDK's other option is the tool runner, which runs your tools and sends the results for you. Choose it for features where you don't need that control.